Darnell, a site reliability engineer at an online retailer, has been asked to write Kubernetes manifests for the internal service that Claude Code users will sign in through. He wonders which objects it takes and which settings he can't skip.

The service is Claude apps gateway, which signs users in and forwards their model requests. In the Google Cloud example, it runs on Google Kubernetes Engine (GKE) as three ordinary objects: a standard Deployment, a Service, and an internal Ingress of class `gce-internal`. Darnell sets three things in the manifests:

* `serviceAccountName: gateway`, the Kubernetes service account bound to the Google service account through Workload Identity
* the Secret Manager CSI driver, mounting secrets as files at `/secrets`, which `gateway.yaml` references in the form `${file:/secrets/jwt-secret}`
* the readiness probe, pointed at `GET /readyz`

This layout is a working example for customer-managed infrastructure rather than a supported production deployment.